At a podcast transcription company, an unfamiliar network block appeared among the addresses allowed to call Claude. Nobody remembers adding it, and the developer wants a history of such edits from now on.

Claude Platform's Compliance API provides one. Once it is set up, its Activity Feed logs every range that a request adds to the IP allowlist or removes from it, which is the way to watch writes made with the beta IP allowlist Admin API (header `admin-ip-allowlist-2026-10-22`). A Claude Console organization that lacks the Compliance API keeps no record of who altered the list.

The monitoring has a weak spot that the developer should cover. A write to the allowlist can remove the range used by the very system that reads the Activity Feed, cutting it off. The monitor should raise an alert whenever it receives a 403 response.